# A backlog of user posts to review with Claude

A community site has accumulated a large pile of user-generated content and wants Claude to analyze it, with no need for instant verdicts. Moderation at that scale is a typical bulk workload. Others in the same family are evaluation runs with thousands of test cases, insights or summaries drawn from large datasets, and mass text generation like article summaries or product descriptions. Claude Platform serves such jobs asynchronously through the Message Batches API.